**`lost`, `no_claude_code` and `launcher_file_not_told`**

`lost`, `no_claude_code` and `launcher_file_not_told` are results at the end of Claude Desktop's `main.log` line `[SSH] Whether conversations on <host> may be resumed here:`, written for a Linux or macOS SSH host and worded differently before version 18.19841.0. They mean that the connection dropped, or that the host didn't say yet which Claude Code or launcher it has. Have the user try again.